**Report object field naming drift in the Zoom Probe SDK**

Report object field naming drift is a compatibility risk that the partner-built Zoom plugin for Claude, in Anthropic's knowledge-work-plugins repository, records for the Zoom Probe SDK. It refers to fields of the SDK's report object appearing under different names. The plugin's Probe SDK reference gives two pairs:

- `basicInfo` vs `basicInfoEntries`
- `supportedFeatures` vs `featureEntries`

The same file's safe upgrade checklist contains a related step: "Validate report schema adapter and downstream consumers."